**New to the Claude Admin API. What request gets me my organization's spend per day?**

Send a GET request to `cost_report` under `https://api.anthropic.com/v1/organizations`, authenticated with an Admin API key (`sk-ant-admin...`) from the Claude Console. Pass `starting_at`, `ending_at`, `bucket_width` and `limit`. This Python follows the Claude Cookbook example, which snaps both timestamps to the start of the day in UTC:

```python
import os
from datetime import datetime, time, timedelta
import requests

days_back = 7
end_time = datetime.combine(datetime.utcnow(), time.min)
start_time = end_time - timedelta(days=days_back)
params = {
    "starting_at": start_time.strftime("%Y-%m-%dT%H:%M:%SZ"),
    "ending_at": end_time.strftime("%Y-%m-%dT%H:%M:%SZ"),
    "bucket_width": "1d",
    "limit": min(days_back, 31),
}
headers = {
    "anthropic-version": "2023-06-01",
    "x-api-key": os.getenv("ANTHROPIC_ADMIN_API_KEY"),
    "Content-Type": "application/json",
}
response = requests.get(
    "https://api.anthropic.com/v1/organizations/cost_report",
    headers=headers, params=params, timeout=30,
)
```

The `min(days_back, 31)` expression respects the maximum of 31 days per request. Priority Tier costs never appear in this endpoint.